**I'm mostly on my phone between meetings. Can I make a mockup from the Claude app and then change who it's shared with?**

You can make it on your phone, but you can't change its sharing settings there. In the Claude app for iOS and Android, ask for a Claude Design design in any conversation and check back later for the result. The Artifacts tab lets you view it full screen, and you can edit the design on mobile too. Sharing settings are the exception: to change those, open Claude on web or desktop.